A `DELETE` request to the Claude Tag API (beta, Claude Enterprise only) that fails with `503` might still have worked. If the resend returns `404`, the resource is already gone. Credentials need an extra step: first check that the ID didn't change, because a credential gets another ID when a person replaces its secret in claude.ai. List the Bundle's credentials and look for the same name and hosts.